# Runbook: scheduled rotation of a Claude Developer API key

Developer API keys for the Claude API belong in a secrets manager and should be rotated on a schedule. This runbook replaces the key used by a Python service.

1. **Create the replacement** on the API keys page of the Claude Console (`platform.claude.com/keys/api-keys`) and save it in the secrets manager. Don't commit it to source control, ship it in client-side code, or include it in a prompt.

2. **Update the place the service reads from.** The Claude Python SDK takes a key in either of two ways, so check which one the service uses:

   ```python
   client = Anthropic()  # reads ANTHROPIC_API_KEY
   # client = Anthropic(api_key=key_from_your_secrets_manager)
   ```

   The first form depends on the `ANTHROPIC_API_KEY` environment variable, which the other Claude SDKs and the CLI also read. The second receives the value your code loaded.

3. **Disable the old key.** Choose **Disable** at this stage because **Re-enable** can undo it if something still depends on the key. Check one setting first: re-enabling isn't possible while **Allow creating new API keys** is turned off. The Admin API now shows the old key's `status` as `"inactive"`, and would show `"active"` after a re-enable.

4. **Confirm that requests succeed** with the new key.

5. **Delete the old key.** This step can't be reversed. The key remains visible in the Admin API's List API Keys with `status: "archived"`.

A suspected leak doesn't wait for the schedule: disable or delete any key you think has been exposed.